**`ui.offer` for mods**

`ui.offer` is an event that Claude Code mods can listen to. Version 2.1.348, released December 15, 2026, made it also fire before a prompt suggestion was generated, which gave a mod the chance to decline the suggestion. A mod interested in toasts alone could narrow what it heard by matching on the place:

```
place: "toast"
```